The LogMeIn Resolve connector for Claude can run scripts and Remote Execution jobs across a device fleet, according to its Claude marketplace listing. Afterward, the technician can check the status of that work without opening a separate console. The listing presents this as a way to "Automate the busywork" for IT teams using Resolve, an endpoint management and remote monitoring platform.